**Design note: classifying refused turns in a Managed Agents session monitor**

**Goal.** The monitor follows Managed Agents sessions and labels a turn as refused when a safety classifier stopped the response for a possible policy violation.

**Scope.** Streaming refusals for Managed Agents are in beta, for all models, on the Claude API and Claude Platform on AWS, and the monitor targets those two platforms. On both, the Messages API version of the feature has the status available instead of beta.

**Signal.** A refusal ends the turn and sends the session idle. The monitor therefore evaluates each `session.status_idle` event in the session's stream.

**Rule.** A turn is labeled refused if `stop_reason.type` is `"refusal"` or if `stop_details.type` is `"refusal"`. One match is enough.

**Rejected alternative A: trust the stop reason alone.** A refused turn may report `stop_reason.type` as `"end_turn"`. A monitor that reads only this field would let such a refusal pass unlabeled.

**Rejected alternative B: treat empty details as success.** Turns that weren't refused always have `stop_details` set to `null`, which makes a null check look like a convenient shortcut. The reverse doesn't hold, since `stop_details` can be `null` on a refused turn too. Its absence is no proof that the turn was accepted.

**Consequences.** The monitor handles a `null` `stop_details` as a normal value and still goes on to examine `stop_reason.type`. It also keeps a default user-facing message ready for refusals that arrive without details.